**Backing out of a Claude artifact with the keyboard**

Leaving an artifact happens in layers: any open menu or pop-up closes, focus travels outward to the artifact panel, and finally the panel shuts, but only if focus is on the panel itself and not on a header button. Check the top of the panel first. Controls there for viewing code, copying content, or downloading mark a legacy artifact, which lacks this route out of its content. An artifact opened on its own page from the Artifacts tab has no panel to close. Otherwise, one key handles every layer: Escape.